**Q: How do I launch a Claude Code cloud session? Browser only?**

The browser is one of four ways in. A Claude Code cloud session, which runs on Anthropic-managed cloud infrastructure, can be started at claude.ai/code. On a phone, open the Claude mobile app and go to the Code tab. The desktop app can start one too. From a terminal, use this command:

```
claude --cloud
```

The feature used to be called Claude Code on the web, but Anthropic lists the mobile app, the desktop app and the `claude --cloud` command as entry points alongside claude.ai/code.